**Worked example: buying a jacket and a backpack with Shopping by Supraise**

This example follows one purchase through Shopping by Supraise, a Claude marketplace plugin for shopping at major US retailers, using the flow that its listing describes.

1. **Ask.** Dana tells Claude that she wants a rain jacket. Claude runs one search and returns real products as product cards in the chat, showing photos, prices from each seller, ratings and a short summary.

2. **Collect.** Dana picks a jacket, keeps talking, and later asks for a backpack too. The plugin allows a cart to be built up over a conversation, so both items can go into it. She is using her Supraise account, which carts require.

3. **Choose the variant.** The jacket opens its Supraise page, where Dana selects the size and colour.

4. **Review and pay.** Nothing has been bought so far, because no purchase ever happens inside Claude. Dana reviews the order on supraise.com and pays there. Her options are a card, Apple Pay, Google Pay or her gift wallet.

5. **Supraise places the order.** After Dana has paid, Supraise orders the goods from the retailer. Claude does not place that order.

6. **Follow up.** The plugin also supports order tracking, so Dana can ask Claude about the jacket and the backpack afterwards. Orders, like carts, depend on her Supraise account.